A developer running a recipe-planning assistant wrote a helper that walks through the chat history before each call and deletes Claude's old reasoning by hand. The helper has become fragile, and she wonders whether she needs it at all.

On the Claude API she doesn't. Thinking blocks are the parts of a response that hold Claude's reasoning. When an application sends them back with the conversation, the model determines which ones stay in the context, so the application has nothing to remove. Claude Opus 5.5, for example, keeps thinking from all earlier turns, while Claude Haiku 4.5 keeps only the turn in progress.

If she wants behavior other than her model's default, thinking block clearing is the tool for it. It changes the default in either direction, toward keeping more or keeping less, and it covers progress updates too.